Reviewing a pull request for a hotel review summarizer, an engineer notices a new line meant to keep model work in the US. The line was copied from a first-party Claude API example, but this service calls Claude through Amazon Bedrock, with a fallback on Google Cloud's Google-managed offering.

The copied line sets `inference_geo`, the request parameter that controls where inference runs on Claude 4.6 and later models. It is not applicable on either platform. On Amazon Bedrock and on Claude Models on Google Cloud (Google managed), the endpoint URL or inference profile determines the inference region, so that is what the engineer should review.

The similarly named offerings behave differently. Claude Platform on AWS and Claude Models on Google Cloud (Anthropic managed) do accept `inference_geo`, as does the first-party Claude API. Which offering the service uses decides where the location is set.